**I'm setting up Merchkit with Claude for the first time. I need to generate an API key and paste it in somewhere, right?**

No API key is involved. The Merchkit plugin for Claude connects in one click with OAuth, an authorization method, and Merchkit's listing in the Claude marketplace says there is no API key to create or paste. What you do need is a Merchkit account, which is the stated requirement. If you later want to cut off the connection, you can revoke access anytime from Settings → API keys → Connected apps. That path passes through a menu called API keys even though you never created a key to connect.